**Q: Doesn't RFC 9728 force a protected resource to send WWW-Authenticate? I assumed that's why MCP demanded it.**

No, the RFC makes it optional. Model Context Protocol (MCP) proposal SEP-985, created 2025-07-16, quoted RFC 9728 Section 5 on exactly this point: "A protected resource MAY use the WWW-Authenticate HTTP response header field, as discussed in RFC 9110, to return a URL to its protected resource metadata to the client." The keyword is MAY. The MCP spec of that date required the header on 401 responses, which went beyond the RFC. SEP-985 used the quotation to argue that MCP could be more flexible and still comply with RFC 9728. Because the SEP is Final and historical, the current MCP specification and its changelog govern present requirements.